Accepting lower-confidence sources is a lawyer's decision. So when a query to the configured legal research tool comes back thin or empty on a standard, such as an FTC rule or a platform policy, Claude should say what it found, halt and ask rather than patch the hole with web results or model knowledge. The user can widen the query, switch tools, allow a web search whose results carry `[web search — verify]`, or mark the point unverified and end there. Anthropic's marketing-claims-review skill, in the claude-for-legal product-legal plugin, calls this rule "No silent supplement."